A museum's audio-guide script generator was tuned against Claude Sonnet 4.5, and the developer wants a few more months on that exact model before reworking the prompts. Claude Sonnet 4.5 is retired, but a retired Claude model may still be available on other cloud platforms. For Sonnet 4.5, that platform is Amazon Bedrock (`bedrock-runtime`), so the generator can call it there.

The exception varies by model, and each one should be checked separately. Claude Opus 4.1 is retired except on Claude Models on Google Cloud (Google managed) and Bedrock. Claude Opus 4 and Claude Sonnet 4 are retired except on Claude Models on Google Cloud (Google managed). A team holding on to Claude Sonnet 4 would therefore use the Google managed offering. Both are partner-operated platforms, where the cloud provider sends the invoice.